Marta shares a university Linux machine with other students and syncs her home directory to her laptop. She sees that the file holding her tokens is readable only by its owner and concludes that it is safe.

That file is the `secrets.json` of the MCP Inspector (v2). Without a key it is plaintext, written with mode `0600`. The mode keeps out other non-root users while it holds, and nothing else. It gives no protection against:

- root, or members of the `docker` group on a container host;
- anyone with a copy of the file, from a backup, a snapshot, a synced home directory or a commit;
- any program running as her user, including the stdio servers that the Inspector starts.

Her classmates are kept out, but her sync creates a plaintext copy. A generated key in `MCP_INSPECTOR_SECRET_KEY_FILE` addresses the copy, provided the key does not travel with it.